**Linked billing in Major (beta)**

Major, a Claude-powered app-building platform on the Claude Marketplace, supports linked billing, a feature that is in beta. One condition applies: Anthropic must bill the customer's Claude Platform organization directly. A customer who meets that condition can link the organization in Major. After the link is made, Anthropic bills the customer for the Claude usage that takes place in Major.